The review job on a long pull request timed out, and Marcus, a contract developer, found no line comments on the diff afterward. His Claude Code Action prompt asked for inline feedback but never mentioned `confirmed: true`.

That omission can explain the empty diff. When a call to `mcp__github_inline_comment__create_inline_comment` leaves out `confirmed: true`, Claude Code Action does not post the comment right away. It buffers the comment, meaning it holds it, and classifies it after the session ends. Real review comments are then posted, and test or probe comments are filtered out. If the run is cancelled, times out or crashes before that point, the buffered comments are not posted at all.

To have each comment posted as it is created, Marcus can tell Claude in the prompt to call the tool with `confirmed: true`.